The Hevy plugin for Claude, which links Claude to the Hevy mobile app for tracking gym workouts, lists four tools whose names begin with `get_` and one whose name begins with `search_`. The four are `get_user_preferences`, `get_user_workouts`, `get_user_routines` and `get_hevy_routine_folders`. The search tool is `search_hevy_exercises`. These five appear among the tools on the plugin's Claude marketplace listing.